After a reboot, or in a newly opened shell, a host running Claude Platform MCP tunnels (research preview) under Docker Compose needs its tunnel token exported again. The `cloudflared` service lists the variable by name alone, so the value comes from the host and there is no fallback:

```yaml
environment:
  - TUNNEL_TOKEN
```

The step to repeat is `export TUNNEL_TOKEN=...`, and it applies whether the tunnel was installed with programmatic access or by the manual flow.